**Q: One plugin from my claude.ai account keeps loading in Claude Code and I don't want it there. How do I switch off only that one?**

Plugins that come from your claude.ai account load in Claude Code under the id `<name>@synced`. You can disable a single one from your shell:

```
claude plugin disable <name>@synced
```

Alternatively, open `/plugin` inside a session and turn it off on the **Installed** tab. Both routes do the same thing: they save `"<name>@synced": false` in your user-level `enabledPlugins` setting, which records which plugins should be on. Your other synced plugins are unaffected. The exception is a plugin your organization marks as required on claude.ai, which you can't turn off this way.